A platform lead at a logistics company lets her engineers run Claude Code in auto mode, where a classifier evaluates actions. She has one category of action that she wants stopped every time. An engineer saying "I really do mean it" should not get it through, and neither should an allow exception that someone adds later.

Claude Code 2.1.136 added a setting for this, `settings.autoMode.hard_deny`. It holds auto mode classifier rules that block unconditionally. A rule placed there applies regardless of user intent and regardless of allow exceptions, so neither of the two routes she worried about gets past it. She puts the rule for that category of action under `hard_deny` and confirms that her team runs 2.1.136 or later, since the setting first appeared in that release.